# Decision guide: will this workspace produce `anthropic_access` events?

Before you query for records of Anthropic staff viewing your data, work out whether the workspace generates them. Those records come from Access Transparency, which writes an `anthropic_access` event to your Compliance API Activity Feed whenever someone at Anthropic views data within its coverage. Some data in an organization falls outside that coverage.

With Enterprise Frontier Safeguards (EFS) or Enterprise Data Controls (in beta on Claude Platform), activation is automatic and you can't switch it off. Ask these questions in order.

**1. Do you offer EFS to your own customers?** If so, a different set of Access Transparency rules governs the organization that carries your customers' traffic, on any of the platforms below. Those rules reach no other organization of yours.

**2. Which platform hosts the workspace, and what have you changed on it?**

| Platform | Actions that activate Access Transparency for that workspace |
| --- | --- |
| Claude Platform | Enabling EFS, attaching a customer-managed key, or turning off Anthropic Human Review |
| Claude Models on Google Cloud (Anthropic managed) | The same three actions, though EFS is the only way to turn off Anthropic Human Review there |
| Claude Platform on AWS | Enabling EFS or attaching a customer-managed key |

Anthropic Human Review is the review, by a small team of approved Anthropic reviewers, of what automated safety monitoring finds.

**3. Did none of those actions happen on this workspace?** Then changes on a sibling workspace don't help it. Activation goes one workspace at a time, so an untouched workspace produces records only when Access Transparency is on for your entire organization.